# Which attribute answers which question? A guide to tunnel certificates in Terraform

The `anthropic_beta_tunnel_certificate` resource, part of the public-beta Anthropic Terraform provider, manages a CA (certificate authority) certificate attached to a tunnel. This guide matches common questions to the attribute or setting that answers them.

**Which certificate is this?** Look at `id` for its unique identifier, which begins with `tcrt_`. To identify it by content, use `fingerprint`, the lowercase hex SHA-256 fingerprint taken over the certificate's DER encoding. Both are read-only.

**Is it still trusted?** Check `archived_at`. A null value means the certificate remains in the trusted set. Otherwise the attribute records when it was archived.

**When did it arrive, and when does it lapse?** Registration time is in `created_at` and expiry time is in `expires_at`, which is `null` if the certificate does not expire. Like `archived_at`, these are read-only RFC 3339 datetime strings.

**It is the tunnel's only certificate and must be replaced. What should be set?** A tunnel left with no certificate refuses MCP traffic. The following block avoids the gap, because the new certificate is registered before the old one is archived:

```terraform
lifecycle {
  create_before_destroy = true
}
```

**The certificate exists, but Terraform does not manage it. What now?** Import it, using an ID made of the tunnel ID and the certificate ID separated by a slash:

```shell
terraform import anthropic_beta_tunnel_certificate.example_beta_tunnel_certificate '<tunnel_id>/<certificate_id>'
```